The Rakuten session at Code with Claude covers the company's experience driving "AI-nization," its name for spreading AI use across the company. Its description says the session shares both the wins and the challenges Rakuten has encountered in that effort and draws on real examples from production. Among the topics listed are how Rakuten evaluates models to maximize business value and how it turns AI memory into a corporate asset.